**I'm translating a Claude tool from PHP to Ruby, and maybe Java afterwards. Will the arguments still arrive as a map keyed by parameter name?**

Among those three, only PHP passes a keyed structure. With the beta tool runner in Anthropic's SDKs, the code that executes a tool gets its input in a form specific to the language. PHP's closure receives an associative array, Ruby's `call` method receives an object with field accessors, and Java's lambda receives a typed object, an instance of the tool's input class. Here is a tool adding `a` and `b` in each:

```php
run: fn (array $input): string => (string) ($input['a'] + $input['b']),
```

```ruby
def call(input)
  (input.a + input.b).to_s
end
```

```java
input -> BetaToolResultBlockParam.Content.ofString(
    String.valueOf(input.a + input.b))
```

When porting, rewrite each `$input['a']` lookup as `input.a`.